Claude Sonnet 5.5 turns off up-front thinking on the Messages API when `thinking.type` is `"between_tools"`, and it accepts that value only at `high` effort or lower. Progress updates still arrive as thinking blocks, while a request with no tools returns only text. A Python SDK example:

```python
import anthropic

client = anthropic.Anthropic()

response = client.messages.create(
    model="claude-sonnet-5-5",
    max_tokens=1024,
    thinking={"type": "between_tools"},
    messages=[{"role": "user", "content": "Name the capital of Portugal."}],
)

for block in response.content:
    if block.type == "text":
        print(block.text)
```